**Am I right that the Cue — Beyond Slides plugin is a single component with nothing outside Claude to connect to?**

No, on both counts. The Claude marketplace listing for Cue — Beyond Slides shows two items under "What's included". The first is called Cue, and it connects to cue.humanmeetsai.com. The second is called cue-decks, and it creates and revises animated presentations, pitch decks, workshop slides and print-ready documents in cue. The plugin therefore has two parts: Cue is the one described by the address it connects to, and cue-decks is the one described by the presentations and documents it creates and revises.